Invoices at a coworking operator go out once a month, and its developer wants one call that splits the month's Claude spending by building, floor and membership tier. Each of those labels is a project tag, a key and value on a Claude project.

The Usage and Cost Analytics API can group by project tag, in beta under the header `analytics-usage-cost-2026-08-24`:

```
group_by[]=tags.claude_project[building]
group_by[]=tags.claude_project[floor]
group_by[]=tags.claude_project[tier]
```

A request grouped by project or project tag can span 31 days, its longest range, on two conditions. `time_bucket_width` must be `1d` or left unset, and `group_by[]` must hold no other dimension, such as `model`. This form of request takes up to 5 project tags, so there is room for two more. A range longer than 31 days or a sixth tag returns a `400` error. Setting `time_bucket_width` to `1d` also makes `ending_at` required.